**Updating an integration that requests the deprecated billing scope**

An integration whose authorization requests still carry `org:billing_attribution` is using a deprecated value. Its purpose, having a customer's Claude organization pay for the Claude API requests that the customer directs the app to make, is served in Claude Platform OAuth (beta) by a different scope name. The value to request is `billing:attribution`, sent by itself or written as `billing:attribution offline_access`.